**`managed_settings.configuration` (Anthropic Python SDK, beta)**

`client.beta.organization.claude_code.managed_settings.configuration` has two methods for the Claude Code managed settings configuration. `retrieve()` is called with no arguments and sends GET /v1/organizations/claude_code/managed_settings/configuration. `update(**params)` sends POST to that same path to change the configuration. Each of the two methods returns a `BetaClaudeCodeManagedSettingsConfiguration`.

```python
config = client.beta.organization.claude_code.managed_settings.configuration.retrieve()
config = client.beta.organization.claude_code.managed_settings.configuration.update(**params)
```